# Questions and answers: credentials and tokens in the Zoom Cobrowse SDK

These answers follow the Cobrowse SDK get-started guide in the Zoom plugin, a partner-built Claude plugin in Anthropic's `knowledge-work-plugins` repository.

**Where does a developer find the SDK Key and SDK Secret?**
Both come from Zoom Workplace. The path is **Advanced** → **Zoom CPaaS** → **Manage**, followed by a click on **Build App**, after which the developer locates the **SDK Key** and **SDK Secret**.

**What does each credential do in the token?**
The token is a JWT (JSON Web Token). In the guide's example, the SDK Key goes inside the payload as the value of `app_key`, while the SDK Secret is used to sign the payload.

**Why is the token generated on a server?**
Server-side generation protects the SDK Secret. The example token server uses the Node.js `jsonwebtoken` library and signs like this:

```javascript
jwt.sign(payload, SDK_SECRET, { algorithm: 'HS256' })
```

**Which fields make up the payload?**
There are six in the example:

```javascript
const payload = {
  user_id: userId,
  app_key: SDK_KEY,
  role_type: roleType,  // 1 = customer, 2 = agent
  user_name: userName,
  iat: iat,
  exp: exp
};
```

The `user_id` and `user_name` fields carry the user's identifier and name, and `iat` and `exp` are times in seconds.

**How does a token distinguish a customer from an agent?**
The `role_type` field does this. A value of 1 marks a customer, and a value of 2 marks an agent.